**Nightly job, Claude Managed Agents. What does the cron task need to create each night?**

Just a session. Managed Agents (beta) has two core objects, and they are created on different schedules:

| Object | Endpoint | How often |
|---|---|---|
| Agent | `POST /v1/agents` | Once |
| Session | `POST /v1/sessions` | Every run |

The Agent is a persisted config that holds `model`, `system`, `tools`, `mcp_servers` and `skills`. Create it before the job is ever scheduled, and store its `id` and `version`. The Session is the individual run, and it always references an agent that already exists. Each night, the cron task loads the stored agent ID and passes it in the session's `agent` field, for instance `agent: "agent_abc123"`, which uses the agent's latest version.